**Worked example: a frontend that can't reach its backend**

Suppose an agent following the Debugging Guide for Autonomous Development, from the archived repository anthropics/riv2025-long-horizon-coding-agent-demo, finds that its frontend cannot reach its backend.

The guide's first step is to stop and use the Think tool to write out four items before acting. Filled in for this case, the template could read:

```
[Think]: "I'm encountering a frontend that can't reach the backend. Let me analyze:
- Expected behavior: the frontend receives the API response
- Actual behavior: the request fails
- Hypothesis: CORS configuration or a wrong port
- Debug strategy: test with curl, verify ports, check the Network tab"
```

This is an integration issue, so the guide's checks are CORS configuration, the frontend and backend ports, a curl test of the endpoint first, and the exact error in the Network tab.

Say the error turns out to be "CORS blocked". The agent then inspects the backend CORS middleware, verifies that the allowed origins include `http://localhost:<frontend_port>`, and checks how preflight OPTIONS requests are handled.

If requests succeed afterwards but nothing displays, the guide has a second integration checklist: log the API response in the frontend, check that the data structure matches expectations, and verify that async operations complete.

The last step carries the rule "Never assume a fix worked". The agent removes or comments out its debug logs, tests the specific issue, tests related functionality, checks for side effects and runs the integration tests. Committing the working solution comes sixth and last.